Carrying over a low randomness setting like 0.2 from OpenAI code breaks requests to Claude Mythos Preview and to Claude 4.7 and later models. Through Anthropic's OpenAI SDK compatibility layer, these models respond with a 400 error to anything under 1, and the fix is to drop the parameter. More generally, the layer's range spans 0 through 1, both ends included, and it lowers any larger number to 1. The parameter in question is `temperature`.